**Worked example: agreeing a definition with the Common Room roi-attribution skill**

Suppose a sales leader asks Claude, running the Common Room plugin's roi-attribution skill, what several reps contributed to last quarter's new business. The skill holds that "pipeline", "won" and "touched by Common Room" vary from customer to customer, so no attribution figure is computed until the definitions are agreed.

This question is window-wide, meaning a quarter or more, or many reps. Claude therefore sizes the actions first, which spares the leader from confirming timing rules that could not be applied. It then proposes this template in one message, to be confirmed or edited:

```yaml
definition: <customer> v1
outcome_object: Opportunity (cot_…)
fields: { created: cf_…, close: cf_…, amount: cf_…, stage: cf_…, type: cf_… }
opp_types: [New Business]
pipeline_stages: [...]
won_stages: [...]            # every naming variant
excluded: { name_contains: ["test"] }
match: Account domain (cf_…) = action's company domain, else contact email domain
sourced_actions: recordsAddedToSep to [sequence destinations]   # and/or tasksMarkedDone
influenced_actions: [contactsResearched, recordsActioned]
timing: { sourced: first sourced action before opp created, within 90 days;
          influenced: any action before close }
```

Read plainly, the proposal ties an action to an account by company domain, falling back to the contact's email domain. A deal counts as sourced if the first sourced action preceded the opportunity's creation, within 90 days, and as influenced if any action preceded its close.

The agreed version stays as text that the leader can paste into a later session. Each answer then opens with `Definition: <name>` and any overrides for that question, so the definition accompanies every number.